Claude Desktop on third-party, shortened to Claude Desktop on 3P, is a deployment mode of the Claude Desktop app. In this mode, all model inference is routed through a provider that the organization configures. Pricing follows consumption: usage is measured in tokens and billed by the organization's cloud provider. There is no seat licensing.